Nadia, a release engineer, adds an automated review step to her team's CI pipeline. No person is present to accept a dialog, and the job fails with `Error: Workspace not trusted`.

For a script or CI job, Claude Code offers a flag that trusts the folder for that run only:

```bash
claude ultrareview --trust-workspace
```

The flag carries a real risk. Once the folder is trusted, git and Claude Code can run programs named in the folder's git configuration and project settings. Nadia should therefore append it only for code she trusts. When the job reviews a pull request whose code she doesn't trust, she should run the review from a branch she trusts.

The flag needs Claude Code v2.1.309 or later; earlier versions of `claude ultrareview` didn't accept it.